`client.beta.organization.rbac_groups.list` lists the groups of a Claude Enterprise from the Python SDK, where the method sits under the `beta` namespace. It calls the Admin API endpoint `GET /v1/organizations/rbac_groups` and needs a key with `read:rbac_groups`. Groups managed by an identity provider (`scim`) are part of the result.

```python
import anthropic

client = anthropic.Anthropic()

groups = client.beta.organization.rbac_groups.list(limit=20)

for group in groups:
    print(f"{group.id}: {group.name} ({group.source_type})")
```